**Recipe: swapping the advisor model in an open Claude Opus 5.6 conversation**

A Python service runs `claude-opus-5-6` with the Claude API advisor tool (beta), which lets that model consult a second model. The advisor is `claude-fable-5-2`, and the team wants `claude-opus-5-5` instead. Both are valid advisors for this executor.

**Preferred route.** Apply the new advisor only to new conversations. Changing the tool's `model` is an edit to `tools`, just like changing its `caching` or removing it, and the edit invalidates earlier thinking blocks. Claude Opus 5.6 enforces the history-editing check on every account, as do Claude Sonnet 5.6, Claude Fable 5.2 and Claude Mythos 5.2, so the edited request would come back as a 400.

**When an open conversation must switch:**

1. List both betas in `client.beta.messages.create(...)`:

```python
betas=[
    "advisor-tool-2026-03-01",
    "thinking-binding-controls-2026-08-01",
]
```

2. Add this member to the request's `thinking` object:

```python
"block_binding": {"prefix_mismatch_behavior": "drop_block"}
```

3. Record on the conversation that it has been edited, and send the setting from step 2 on the swapping request and on each request afterward. A later request that omits it fails the check.

4. Keep appending the complete `response.content` to `messages` after every turn. The `advisor_tool_result` blocks produced by the earlier advisor stay in place.

5. Retain `advisor-tool-2026-03-01` even if the advisor is eventually removed altogether, because that beta is what gets the historical `advisor_tool_result` blocks accepted.

The same steps cover a `caching` change, although `caching` is best set once and left alone.